**Comparison: three skills in OpenAI Ads Optimizer and the limit each one states**

Automations.app offers OpenAI Ads Optimizer as a Claude marketplace plugin of educational skills for OpenAI ChatGPT Ads. The plugin is independent, with neither an affiliation with OpenAI nor an endorsement from it. Several of its skill descriptions pair a task with an explicit limit, and three of them are compared here.

| Skill | What it does | Stated limit |
|---|---|---|
| `ads-readiness-audit` | Assesses eligibility, setup, billing readiness and campaign launch dependencies for ChatGPT Ads | Works without account changes |
| `budget-pacing-scenario` | Constructs bounded hypothetical spend scenarios | Initiates no payments and changes no campaign settings |
| `bid-strategy-diagnostics` | Assesses delivery and bid warnings | Uses confirmed campaign settings instead of guessing algorithm behavior |

The limits are of two kinds. For `ads-readiness-audit` and `budget-pacing-scenario`, the limit is on action. The audit looks at whether billing is ready but leaves the account as it found it, and the budget skill models spending that remains hypothetical, so no money moves and no setting is edited.

For `bid-strategy-diagnostics`, the limit is on evidence. When a delivery warning or a bid warning needs assessing, the skill reasons from campaign settings that have been confirmed. Speculation about how the algorithm behaves is what its description rules out.